**How to get the Deal Desk workshop app running**

Deal Desk is the Claude Managed Agents workshop app in the `production-ready-agent/` folder of Anthropic's `anthropics/cwc-workshops` repository. These steps take its `starter/` app from a fresh checkout to a running local server.

1. Gather the prerequisites. You need an Anthropic API key with the Managed Agents beta enabled, the `ant` CLI, bun and `jq`. On macOS, the CLI installs with `brew install anthropics/tap/ant`.

2. Copy the example environment file, put your key into `ANTHROPIC_API_KEY`, and provision the shared resources:

```bash
cp .env.example .env
# Fill in ANTHROPIC_API_KEY.
./bin/setup.sh
```

The script creates the environment, the sub-agents, the coordinator agent, the memory store and the files. At this point the coordinator is at v1 and has no roster of sub-agents. The resulting IDs are written back into `.env`, which the script then copies into each app.

3. Give the coordinator its team:

```bash
./bin/enable-multiagent.sh
```

This adds the sub-agent roster and moves the coordinator to v2. The workshop has you run it midway through, but running it now is safe. Sessions in Deal Desk always use the latest agent version, so any session created after this step gets the roster.

4. Install and start the app, then open http://localhost:3000:

```bash
cd starter && bun install
bun dev
```

The key the app uses comes from its own `.env`, which `setup.sh` syncs from the repo-root `.env`. Because `lib/anthropic.ts` reads that file directly, an `ANTHROPIC_API_KEY` exported in your shell won't shadow the value in the file.